A marketing team lead suspects that the team's drafting agent keeps making the same slip, and that several colleagues ask it for the same style without anyone having written that down. Reading one conversation reveals neither, because each looks like a one-off. Anthropic says that dreaming, a research preview in Claude Managed Agents announced on May 6, 2026, surfaces patterns that a single session can't see. Its two examples match the lead's suspicions: recurring mistakes, and preferences shared across a team. Dreaming works by reviewing an agent's past sessions alongside its memory store, so it has more than one session in view when looking for patterns. It then produces a reorganized version of that memory.